**Q: We're moving our agent to Sonnet 5.5 on the Claude API. The loop currently adds a short reminder after each and every tool result. Can we keep doing that if we use the turn-scoped system message?**

Not at that frequency. On Sonnet 5.5, a per-turn reminder should not be sent after every tool result, and changing the form does not get around this. The guidance covers the turn-scoped system message (`"clear_at": "next_user_message"`, beta `mid-conversation-system-clear-at-2026-08-21`) as well as a `text` block appended after the `tool_result` blocks.

Sonnet 5.5 also has preserved thinking, meaning thinking blocks are checked against the earlier conversation. When you cut back on reminders, stop adding new ones, but leave any copies already sent in running conversations exactly where they are.